**Scoping memo: does our product need to handle Claude streaming refusals?**

While a Claude response streams, safety classifiers review it and may stop it over a possible policy violation. The result is a streaming refusal. Whatever events had gone out by then remain delivered, and the API has no means of withdrawing them, so an app that displayed partial text has to throw it away and show a message instead.

*Which components are in scope.* A component needs refusal handling if it does any of these things:

1. Puts text in front of users while it is still arriving.
2. Takes action on partial output, a tool call for example, before the response has finished.
3. Carries on a conversation after a stream ended early.
4. Listens to the events of a Managed Agents session.

*Which deployments are in scope.* Streaming refusals are always on. Through the Messages API they are available for all models on the Claude API, Claude Platform on AWS, Amazon Bedrock, Amazon Bedrock (bedrock-runtime), Claude Models on Google Cloud (both Anthropic managed and Google managed) and Microsoft Foundry. Through Managed Agents they are in beta, on the Claude API and Claude Platform on AWS.

*What differs for Managed Agents.* There the refusal finishes the turn and the session becomes idle, signaled by a `session.status_idle` event. A listener should mark the turn refused when either `stop_reason.type` or `stop_details.type` is `"refusal"`. Testing one field alone misses cases: a refused turn can report `"end_turn"` as its `stop_reason.type`, and its `stop_details` can be `null`.